Two variable names and two image names don't obviously line up for a car-dealership group's engineer, who is connecting a vehicle-stock server to claude.ai through a Claude Enterprise MCP tunnel on Docker Compose. In the stack's `.env` file, `PROXY_IMAGE` is the `tunnel-gateway` image and `TUNNEL_CLIENT_IMAGE` is the `tunnel-client` image. Both are pinned by digest:

```bash
PROXY_IMAGE=us-docker.pkg.dev/anthropic-public-registry/images/tunnel-gateway@<gateway-digest>
TUNNEL_CLIENT_IMAGE=us-docker.pkg.dev/anthropic-public-registry/images/tunnel-client@<client-digest>
```

The placeholders take the digests from the MCP tunnel releases page, each starting with `sha256:`.

These public addresses change in two cases. If the group copied the release to a private registry, both variables take the addresses of the copies. If the engineer built an image to work with a forward proxy, the matching variable points to it as `<repository>@<digest>`, and he signs in to that registry on each host that runs the stack.